**Tone posture and factual accuracy in the `demand-draft` gate**

The last two items of the pre-draft checklist in the `demand-draft` skill (litigation-legal plugin, Anthropic's claude-for-legal repository) address tone and facts. Item 6, tone posture, asks the user to confirm what the intake recorded: relationship-preserving, measured or scorched-earth. That choice drives verb choice, framing and consequence language. Item 7, factual accuracy, requires every fact in the draft to be verified, not "probably true." Facts not yet verified are to be listed, and they are flagged `[VERIFY: ___]` inline.